No warning arrived in the inbox before a garden-center plant identifier lost access to Claude during a trial. The developer had created the credential with a 1 day lifetime and had assumed a notice would come first.

Anthropic does email a warning before a Developer API key expires, under one condition: the key must last at least 3 days. The 3 hours and 1 day presets in the Claude Console fall below that line, while the 7 days and 30 days presets meet it. The message goes to the key's creator.

For the next trial, the developer can create a key that lasts 3 days or longer and receive the email. With a shorter key, the API keys table in the Console is the place to look, because it shows each key's expiration. The lifetime is fixed at creation and can't be changed later.